**How do I hide the Claude.ai sign-in option so staff see only our provider on Claude Desktop's login screen?**

On third-party (3P) deployments, `disableDeploymentModeChooser` does this. It is a boolean labeled "Disable Claude.ai sign-in," false by default and available since Claude Desktop 1.3834.0. Set to `true`, it hides the option to sign in to Claude.ai, leaving only the configured provider at the login screen. The key is not available in the Admin Console.

A newer key, `deploymentMode` (since version 4.16336.0), replaces it, with the value `3p` taking the place of `true`. That value blocks Claude.ai sign-in only when the configuration names a connection, and versions earlier than 4.16336.0 do not read `deploymentMode`.